**MCP gateway: how does it tell eval traffic from production, and where do the credentials live?**

The credential decides the route. As described in Anthropic's article "Don't let infrastructure slow down your agent build", an MCP gateway places one authenticated endpoint in front of all the MCP servers an agent uses to reach company systems. The agent gets one URL and a separate credential for each environment. The gateway checks identity, authorizes each tool, logs every call, and uses the credential to send the call either to the snapshot (a frozen copy of real data) or to production. Each credential belongs in your company's secrets vault. The agent's runtime fetches it at start, and it is never written into the agent's code or config.